**`--server-side=false` in a sandbox chart reinstall**

`--server-side=false` is added to `helm install` when you reinstall the self-hosted Claude Managed Agents sandbox chart and two conditions both hold. You use Helm 4, and you first installed from the release archive's Kustomize overlay. The reinstall is the recovery for an environment that GKE's removal of Agent Sandbox `v1alpha1` left unswitched.

```bash
helm install cma kubernetes/chart --namespace cma -f cma-values.yaml --wait --server-side=false
```